`max_tokens` works as a backstop on Claude API output and fails as a tuning knob for cost, according to Anthropic's coding runs. In those runs a tight cap cut off a large share of attempts, and few of the cut-off attempts were solved. Spend per attempt went down, but the number of solves went down in proportion. Cost per solved task, the unit that matters when optimizing API spend, did not improve.